**Starting a talking-avatar video with the QuickDesign CLI**

Later segments of a multi-segment talking-avatar video depend on the audio of the opening clip, so that clip is rendered on its own before the rest. It is a vertical 9:16, 1080p Seedance 2.0 reference-to-video call with native audio; the `--generate-audio` option needs no flag because it defaults to on. In the quickdesign plugin's UGC video pipeline, this sequential step is the generation of Segment 1:

```bash
quickdesign video generate \
  --provider seedance \
  --reference-image <seg1-ref.png> \
  --aspect-ratio 9:16 --duration <Ns> --resolution 1080p \
  --wait -o <seg1.mp4> \
  -p '<prompt using @Image1 reference syntax>'
```